**Why does my phone get several push approvals when I open a single SSH remote session in Claude Desktop on Windows? My password is only asked once.**

With the OpenSSH client, a Windows device signs in to the host at least twice each time it connects or reconnects, plus once for each terminal, and a Windows host needs at least one more sign-in each time. Claude Desktop repeats a typed password or key passphrase for the other sign-ins of that connection, which is why you enter it once.

One-time codes, push approvals, and security key touches work differently. A host that asks for one of those asks again at each sign-in, so you see a prompt for every one.